Where should a C# program's Claude API credentials come from? Never from a literal typed into the code. On a development machine, the preferred route is to let the Anthropic SDK find them, which it does through `ANTHROPIC_API_KEY`, `ANTHROPIC_AUTH_TOKEN` or a profile from `ant auth login`. That route is `AnthropicClient client = new();`. Only when the program must supply one specific key does it use the alternative, `new() { ApiKey = ... }`, with the value read at run time.